A freight quoting assistant on `claude-opus-5-5` wraps every Claude API call in a retry loop. One conversation fails every attempt with a 400 error saying a thinking block "is bound to a different conversation." The developer then deletes the single block that the error names, as the message suggests.

Neither move solves the problem. The error comes from the preserved thinking prefix check, which fails a thinking block when content before it changed after Claude produced it. An identical retry can't work, since the history still holds what the code changed. Removing only the named block isn't enough either, despite the message's wording.

To get the quote moving, the developer sends the beta header `anthropic-beta: thinking-binding-controls-2026-08-01`, sets `thinking.type` to `"adaptive"`, and sets `thinking.block_binding.prefix_mismatch_behavior` to `"drop_block"`. The API then drops the invalid thinking. The lasting fix is code that only appends to the conversation.